**Q: A customer's RFQ gave payment terms that differ from ours and said nothing at all about freight. How does the claude-for-manufacturing intake form record that?**

The form has four commercial-term fields, `payment`, `freight`, `packaging` and `liability`, each recorded as the customer stated it. They sit at the inquiry level, not per line. Capturing them on the form keeps a stated term from disappearing between intake and the quote.

In your case, `payment` holds the customer's term as stated, and because it clashes with the plant's standard it is flagged rather than silently accepted. Since freight was never stated, `freight` is null, which is not the same as an empty string, and it goes in the missing register, the list of fields that the customer never stated.